`ANTHROPIC_API_KEY` ranks above the federation tiers in the order the Anthropic SDK uses to resolve credentials. A key left in the environment therefore overrides Workload Identity Federation, the feature that authenticates workloads to the Claude API with short-lived identity tokens, and it does so silently. During a migration from API keys to federation, confirm that the variable is unset in every place the workload runs: the container environment, CI secrets and shell profiles.